Users of an architecture firm's drawing-review assistant have begun forwarding its messages to the developer with a question mark. A typical line reads "layer fix → reexport → mismatch persists, see earlier hypothesis," and nobody ever saw that hypothesis. The assistant runs on Claude Fable 5 and makes many tool calls per job.

The pattern is recognized. In extended or agentic conversations, meaning many tool calls and a large working context, Claude Fable 5 can write text that is hard to follow: dense arrow-chain shorthand, deep implementation detail, references to thinking the user never saw, or overly technical phrasing. A communication-style addendum, which is extra prompt text about how to write for the user, mitigates it. One can begin like this:

```text
Terse shorthand is fine between tool calls. Your final summary is different: it's for a reader who didn't see any of that.
```